**Q: Our quality lead asked me whether Claude for Manufacturing can tell us from M3 which lot went out on a given shipment. Can it?**

It cannot establish that from Infor M3 alone. The Claude for Manufacturing plugin notes that the lot on a shipment or a receipt is not in the output of the M3 calls it makes for those records.

Some lot data is still read: on-hand lots, which come from `MMS060MI_List` in the field `BatchNumber`, and lots on work orders. What shipped by lot, or came in by lot, is treated as **unverified** until confirmed. The skill is also told to say in its output which input fell back and why.